`cache_control`, the prompt caching marker of the Claude Messages API, has two valid positions. Written inside a content block, it belongs on the last block of the stable prefix, meaning the opening part of the prompt that stays the same between requests:

```json
{"type": "text", "text": "<large shared prompt...>", "cache_control": {"type": "ephemeral"}}
```

Written at the top level of the request body, alongside `model` and `messages`, it is placed automatically on the last cacheable block.